A screenplay-feedback tool on `claude-fable-5-2` has a home-made repair routine: read the position in the Claude API's "The block is bound to a different conversation" error, delete that one thinking block, and retry. Long sessions go through this several times before succeeding.

The error names one invalid block at a time. Once that block is gone, the same 400 points to the next. These blocks fail the prefix check because content before them changed, so clear them in one pass:

1. Delete the named block together with every `thinking` and `redacted_thinking` block that follows it.
2. If the history includes `role: "system"` messages, or two messages of the same role back to back, delete every `thinking` and `redacted_thinking` block instead.
3. Keep all other blocks and send the request again.
4. Never put the deleted blocks back.